# Decision Guide: What an Agent Should Do in Edge Cases

In `system-prompt-design.md`, a reference in the plugin-dev toolkit for Claude Code plugins (Anthropic's claude-plugins-official repository), specificity runs through the recommended system prompt. Responsibilities are numbered from the primary task down to supporting ones, the process is a numbered series of concrete steps, and quality standards come with specifics. Edge cases, the unusual situations an agent may meet, are each paired with a handling approach:

```markdown
- [Edge case 1]: [Specific handling approach]
```

The analysis, generation and validation templates supply these pairings.

**Did the agent find nothing wrong?**
- An analysis agent gives positive feedback and validation.
- A validation agent confirms that validation passed.

**Did it find too much?**
- An analysis agent groups the issues and prioritizes the top 10.
- A validation agent groups violations by type and shows the top 20.

**Is something unclear or missing?**
- An analysis agent facing unclear code requests clarification instead of guessing.
- A generation agent with insufficient context asks the user for clarification.
- A validation agent facing ambiguous rules documents the uncertainty and requests clarification.

**Do existing patterns conflict?**
- A generation agent follows the most recent or explicit pattern.

**Are the requirements complex?**
- A generation agent breaks them into smaller pieces.

All three templates answer unclear input with a request for clarification, and only the validation template adds a written record of the uncertainty. The overflow limits differ as well, at 10 issues for analysis and 20 violations for validation.